**Q: I'm wiring up alerting for Claude Managed Agents. I planned to catch refusals in my error path, but nothing lands there. Where does the signal show up?**

Look at the `session.status_idle` event. When a turn in Claude Managed Agents is refused, that turn ends, the session goes idle, and the idle event is what reports the refusal. Your alerting code therefore belongs in whatever handles `session.status_idle`.

Receiving the event isn't enough to raise the alert, because a turn that wasn't refused shouldn't page anyone. Check two fields first: count the turn as refused if `stop_reason.type` is `refusal` or if `stop_details.type` is `refusal`. One of them may be the only indication. If the session uses async tools, later idle events can repeat a refusal, so guard against sending the alert twice.